**`organization_id` on List Plugin Marketplaces**

`organization_id` is an optional query parameter of the Claude API's `GET /v1/organizations/plugin_marketplaces` endpoint for Claude Enterprise. It serves a `read:org_audit` or `read:compliance_org_data` key that was created for all of a parent organization's linked organizations, letting it read a child organization instead of the one the key was created in. The value is the child's UUID or its `org_`-prefixed ID. Any other format returns a 400. A 404 comes back when the organization is not a child of the key's parent, or when the Plugins API is not available there.